# How to fit the Claude Code self-hosted runner to your git hosts and scripts

These steps customize the self-hosted runner, which executes Claude Code cloud sessions on your Linux or macOS hosts. Self-hosted environments are in public beta on Team and Enterprise plans.

1. **Redirect a git hostname.** With split-horizon DNS, pass `--git-host-rewrite <from>=<to>`. Before cloning, the runner changes source URLs of the form `https://<from>/...` to `https://<to>/...`.
2. **Switch a host to SSH.** For a git host that accepts only SSH, pass `--git-ssh-rewrite <host>`, which turns `https://<host>/...` into `git@<host>:...` before the clone. Both rewrite flags are unset by default, can be repeated, and have no environment variable.
3. **Wrap the session process.** The runner spawns its own binary for each session unless `--exec-path <path>` (`SELF_HOSTED_RUNNER_EXEC_PATH`) names another binary or a wrapper script.
4. **Add lifecycle hooks.** Point `--hooks-dir <path>` (`SELF_HOSTED_RUNNER_HOOKS_DIR`) at your directory of lifecycle hook scripts. No directory is set by default.
5. **Give the `post-session` hook enough time.** Its budget is 60 seconds unless you change `--post-session-hook-timeout-sec <n>`. The budget applies on every session end, including runner shutdown.

With example hostnames and paths, the command looks like this:

```bash
claude self-hosted-runner \
  --environment-secret-file /etc/runner/secret \
  --git-host-rewrite git.example.com=git.internal.example.com \
  --git-ssh-rewrite ssh-only.example.com \
  --exec-path /opt/runner/wrapper.sh \
  --hooks-dir /opt/runner/hooks \
  --post-session-hook-timeout-sec 120
```

The environment variable for step 5 is `SELF_HOSTED_RUNNER_POST_SESSION_HOOK_TIMEOUT_MS`, which takes milliseconds, so the same budget is `120000`.